Claude enterprise search (the "Ask Your Org" project on Team and Enterprise plans) keeps working when a connector fails. A connector links the project to a work app such as Slack or Microsoft 365. After a failure, the project searches the remaining connected tools and displays a notice about the connector that failed. The user should try reconnecting that tool through Settings > Connectors, then contact an organization Owner if the issue persists.